**I use a `precondition` object on my memory updates. I can reuse it when deleting, can't I?**

No. In Claude Managed Agents (beta), the `precondition` object, shaped `{"type": "content_sha256", "content_sha256": ...}`, belongs to the update operation only. Deleting a memory, which is one text document inside a memory store, uses this endpoint (DeleteMemory):

```
DELETE /v1/memory_stores/{memory_store_id}/memories/{memory_id}
```

Its optional parameter is named `expected_content_sha256`, and it carries the content hash that you expect the memory to have. You can also leave it out and delete by ID alone. If your code has a shared helper that attaches `precondition` to memory requests, limit it to updates and use `expected_content_sha256` on deletes.